A startup founder asks what a weekday morning summary of her team's chat and code reviews might cost before she turns one on. She is looking at the daily-brief quickstart, a scheduled Claude Managed Agents project in anthropics/claude-quickstarts.

Its authors published their test figures. On a busy day, meaning two Slack channels and two GitHub repositories with around 140 messages and 25 pull requests between them, a run cost about $1.50 on Claude Opus 5 and about $1.00 on Claude Sonnet 5. A run that found every source unreadable cost $0.15 to $0.30.

Those tests were run before the quickstart's default model moved to Claude Sonnet 5.5, so the README tells users to check their own costs. The founder can do that by starting a run, since the script prints each run's cost:

```bash
scripts/run.sh
```